"Do last month's lessons disappear on their own?" asks the developer of a chess coaching app built on Claude Managed Agents. She had assumed that a conversation with the coach was thrown away once the player closed the board, so she never wrote any cleanup code.

The conversations remain. In Claude Managed Agents (beta on the Claude API and Claude Platform on AWS), a session is a stateful resource, and its transcript persists until you delete it. If she wants old lessons gone, she has to delete them herself.

The product's Zero Data Retention (ZDR) status is a related point. Claude Managed Agents is not eligible for ZDR, with one exception: self-hosted Managed Agents under Legacy ZDR. Both parts of that exception have to apply, so running self-hosted workers outside Legacy ZDR doesn't qualify.